**My Linked billing app says "In review", but I published it long ago. Is that a bug?**

*I thought review happened only once.*

Not necessarily a bug: **In review** means Anthropic is reviewing either the app or a change to it, so the label isn't limited to a first submission. The OAuth apps page in the Claude Console (platform.claude.com/customers/oauth-apps) lists each Linked billing (beta) app with one of four statuses:

| Status | Meaning |
| --- | --- |
| **Testing** | The app hasn't been published |
| **In review** | Anthropic is reviewing the app or a change to it |
| **Not approved** | Anthropic reviewed the app or change and didn't approve it |
| **Active** | The app is live, and any eligible customer can link to it |